**Signing in to an Anthropic-operated public gateway endpoint from Claude Code**

For a user whose Claude Code sign-in involves a public gateway endpoint that Anthropic operates, support dates from July 9, 2026. The release on that day, Claude Code 2.1.206, listed it as a gateway change, and the slash command that gained the support was `/login`.